**Where does `prefix_mismatch_behavior` go in the request?**

*New to the Claude API. Claude Mythos 5.2 rejected a thinking block as "bound to a different conversation," and the error mentions `"drop_block"`. Is it a top-level field?*

No, it is nested under `thinking.block_binding`, and `type` should be `"adaptive"`:

```json
{
  "thinking": {
    "type": "adaptive",
    "block_binding": {
      "prefix_mismatch_behavior": "drop_block"
    }
  }
}
```

The body alone isn't sufficient. Add the beta header `anthropic-beta: thinking-binding-controls-2026-08-01`, and repeat both on each later request in the conversation. The API then drops the invalid thinking blocks instead of rejecting the request.

Two cases call for removing the thinking by hand instead of using this setting: your requests turn thinking off, or the change you made to the history was removing a secret, personal data or injected text.